Oluwaseun is writing the internal wiki entry for his company's Claude Code setup on Microsoft Foundry. He has a blank row labeled "how stored data is encrypted" and hopes to fill it with one line.

Microsoft Foundry doesn't have a single answer. For Claude Code on Foundry, encryption at rest depends on the hosting option of the particular deployment, which is either Hosted on Azure or Hosted on Anthropic. His first job is to find out which of the two his deployment uses.

If it is Hosted on Anthropic, requests are routed to Anthropic infrastructure, where disks are encrypted with AES-256. He can write that in the row.

That statement covers Hosted on Anthropic deployments only. For a Hosted on Azure deployment, he needs to look up where that option processes and stores data instead of copying the same line.